The quality and PLM entries in the Claude for Manufacturing plugin's `known-systems.md` describe two different access pictures. Quality management systems (ETQ, MasterControl, Greenlight Guru, IQS) are mostly REST, and the registry rates ETQ and MasterControl at Tier 3. Product lifecycle management systems (Windchill, Teamcenter, Arena, Autodesk Vault) vary widely, and Vault is on-prem. Windchill and Teamcenter are rated Tier 3 or 4 as heavy enterprise PLM, with the warning: "Scope tightly or it becomes its own engagement."